**Design note: clicks and written approvals in the `/claude-api build-eval` interview**

`/claude-api build-eval`, a command of the `claude-api` skill, builds an eval for a Claude app: inputs, a runner and grading. Its interview collects input from the user in two different ways.

*Decisions by click.* Choices such as which type of grader to use, where the inputs come from, what "good" means for the app and which guardrails matter are posed with the `AskUserQuestion` tool. This tool shows structured multiple-choice questions and accepts as many as four related ones per call, with between two and four concrete options apiece. The interview lists its recommendation first, because reacting to a proposal is easier than answering an open question from scratch. A user who trusts the defaults finishes in seconds, and one who disagrees overrides at the exact point of disagreement. The interview does not write an "Other" option, since the tool appends a free-text one by itself. Headless runs may lack the tool, and the fallback there is a single short question at a time.

*Approvals in prose.* Two points are always literal pauses: the inputs and the grading method. Building does not continue until the user clearly says yes, and the builder's own opinion that the proposal is fine is no substitute. If agreement took several rounds, the final version is restated in one message and confirmed once more. Nowhere else does the workflow wait for a written reply.

Those two points match what matters most in an eval. Its exact shape counts for much less than the owner's agreement that the inputs are the cases they care about and that the grades measure the right thing.